Felix is finishing the page that Zoom sends users back to after they authorize his event-scheduling app. He asks how the server can tell that a returning request belongs to a login that it started.

The OAuth `state` parameter does that, protecting against CSRF (cross-site request forgery). The Zoom Apps security guide in the partner-built Zoom plugin (anthropics/knowledge-work-plugins) says to always validate it. Felix generates a random value before the redirect, stores it in the session, and compares it on the callback:

```javascript
const crypto = require('crypto');

const state = crypto.randomBytes(16).toString('hex');
req.session.oauthState = state;

app.get('/auth', (req, res) => {
  if (req.query.state !== req.session.oauthState) {
    return res.status(403).send('Invalid state - possible CSRF attack');
  }
  // Proceed with token exchange
});
```

A mismatch returns HTTP 403, and the token exchange proceeds only when the values match.